**Why a late MCP security fix may have no public record yet**

A security fix approved in the last month before a Model Context Protocol (MCP) specification release may not show a public decision or validation record right away. During an embargo, that record is held in the restricted channel, and publication waits until disclosure is permitted. The handling follows MCP's existing security reporting and disclosure process, which SEP-3398, the release-cycle proposal accepted 2026-10-14, applies to security-sensitive details of hard-freeze changes.